Ravi maintains a research agent for a biotech team that uses Claude through Google Cloud. He tried guessing the address by tacking `/v1/deployments/...` straight onto the Google hostname, and wants the real layout.

On Google Cloud (Anthropic managed), the Managed Agents Update Deployment endpoint (beta, POST) has a prefix in front of the API path:

```
https://claude.googleapis.com/v1/projects/$ANTHROPIC_GOOGLE_CLOUD_PROJECT/locations/global/workspaces/$ANTHROPIC_GOOGLE_CLOUD_WORKSPACE_ID/invoke/v1/deployments/$DEPLOYMENT_ID
```

Read from left to right, the host `claude.googleapis.com` is followed by `/v1`, the project, the location `global` and the workspace. Next comes `/invoke`, and only after it the familiar `/v1/deployments/{deployment_id}`, which identifies the deployment, meaning the configured agent instance being changed. `/v1` therefore appears twice. Ravi fills in three values: his project, his workspace ID and the deployment ID.